**Worked example: following work across Claude Code sessions**

A developer running Claude Code 2.1.223 hands a refactor to a background session and wants to know what kind of session is in front of her. She runs `/status`, which since 2.1.221 names the kind: `interactive`, or a background job marked `attached` or `unattended`.

The background session behaves as 2.1.221 defined. It commits and pushes so the work is preserved, and it obeys the git instructions in her CLAUDE.md. A draft PR is opened only if the task calls for one. Its last act is always a report of where the work lives. When she tries an alternative approach with `/fork`, the forked session gets a fresh worktree and leaves the original checkout alone.

Later she resumes a background agent whose requested subagent model is restricted. The parent model runs instead, and 2.1.223 shows a warning about it. The same warning covers workflow agents, forked skills and slash commands.

She also has a cloud session that she would like to finish on her own machine. A `/teleport` hint, added to cloud sessions in 2.1.223, shows the command:

```bash
claude --teleport <session id>
```

Finally, she wants Remote Control, the feature that web and mobile clients attach through, to start automatically. Editing the repo's `.claude/settings.json` or `.claude/settings.local.json` would not achieve this, because from 2.1.222 repo-local settings can only turn auto-start off. She opens `/config` and enables it at user scope.